**We turned on `drop_block` for Claude Fable 5.2 and the 400s from mismatched thinking blocks are gone. Can I close the ticket?**

Keep it open. Those 400 errors came from the Claude API's preserved-thinking check, which rejects a replayed `thinking` block when the system prompt, tools or earlier messages no longer match the ones that produced it. Opting in to `drop_block` leaves the mismatch where it was. It exchanges a failure you could see for a silent loss of that reasoning, and Anthropic's Claude Fable 5.2 migration guide calls it a stopgap. The fix is to find the edit your code makes to already-sent content, then remove it or replace it with an append-only form where one exists.